**npm permission errors with Claude Code**

*Hi all, new here. A while back I installed Claude Code through npm, and now npm is throwing permission errors at me. Is there a cleaner way out than fighting npm?*

Yes. If you previously installed Claude Code with npm and the permission errors are npm-specific, switch to the native installer:

```bash
curl -fsSL https://claude.ai/install.sh | bash
```

Afterwards, open a new terminal and run `claude --version` to see whether it still prints the old version.

Permission errors coming from the native installer itself are a different case. There, the target directory it installs into may not be writable, so check that directory's permissions.